Fatima, a cloud administrator, relies on a switch that stops risky cloud requests from passing through her Claude Code proxy. She is restoring older configuration files and wonders whether the protection survives.

On the self-hosted Agent Proxy, that switch is the variable that blocks dangerous cloud calls. If the rollback's restore removes or changes it, she sets it again before restarting the proxy. An older proxy can ignore the variable, so she relies on the permissions of the proxy's cloud identity and of saved cloud credentials as the limit.

After the restart, she checks the proxy's log for a new line of this kind:

```
agent_proxy_dangerous_cloud_calls_blocked
```

Without a new line, the blocks are off, even if the variable is set.